`copy.deepcopy(initial_message)` is the step in the Claude Cookbook's Python recipe for speculative prompt caching that secures a cache hit. The pattern warms the Claude API's prompt cache with a one-token request while the user types, and the later request reads that cache only when its context is exactly the same. The recipe therefore copies the warmed message, `initial_message`, and adds the question as another text content block after the cached block, leaving the cached block unchanged.

```python
import copy

user_question = "What is the purpose of the BtShared structure?"
cached_message = copy.deepcopy(initial_message)
cached_message["content"].append(
    {"type": "text", "text": f"Answer the user's question: {user_question}"}
)
```